A freelance developer's Claude Code mod builds a handoff summary from the prompt text, the conversation so far, the session's identifier, and the list of agents. A test has no session, so she needs to invent all four.

With `claude plugin test`, she registers stubs with `on`, functions that answer the mod's calls in Claude Code's place. Her mod calls `$.prompt.read`, `$.session.messages`, `$.session.id`, and `$.agent.list`, and each stub takes the call's name without the `$.`:

```typescript
on('prompt.read', () => ({ value: { text: 'draft', cursor: 0 } }))
on('session.messages', () => ({ value: [{ role: 'assistant', text: 'Done.', toolUses: [] }] }))
on('session.id', () => ({ value: 'abc123' }))
on('agent.list', () => ({ value: [] }))
```

The `value` field holds what each call resolves to in the mod: an object with `text` and `cursor`, an array of messages, a string, and an empty list. The two `text` strings are hers to fill in.